**The reload succeeded but the new folder isn't there**

One reason a TypeScript Agent SDK `reloadPlugins()` call resolves with only the old plugins in `result.plugins` is an outdated Claude Code executable. Versions before v2.1.301 disregard the `addPlugins` list of extra folders and refresh the existing plugins alone. Running an executable at v2.1.301 or later, with Agent SDK v0.3.301 or later, resolves this. To find out which version the session is using, inspect the `claude_code_version` field of the init message.